**Troubleshooting: 400 errors when clearing fields with `agent_with_overrides` in Managed Agents**

Claude Managed Agents lets a session creation request change an agent's configuration for that one session by passing an `agent` object with `"type": "agent_with_overrides"`. A field sent as `null`, or as `[]` for a list, is cleared. Three fields can reject that request.

**Symptom: 400 with `agent_model_required`.**
The request sent `model: null`. A session's model is never clearable. Omit `model` to inherit the agent's model, or supply a replacement value.

**Symptom: 400 after clearing `tools`.**
The session's effective `skills`, meaning the skills in force after inheritance and overrides, is non-empty. Skills depend on the `read` tool, so a session that has skills can't have its tools cleared. If the skills are needed, supply a `tools` list that keeps `read` available. If they aren't, note that `skills` itself can be cleared.

**Symptom: 400 after clearing `mcp_servers`.**
The effective `tools` still includes an `mcp_toolset` entry, a tool entry that refers to one of the agent's MCP servers. Override `tools` in the same request to drop those entries, and clear `mcp_servers` alongside it.

**A trap when applying these fixes.** Overrides never merge with the agent's stored configuration. The `tools` value sent is the session's complete tool list. When rewriting `tools` to remove `mcp_toolset` entries, include every other tool the session should keep, because anything left off the list is unavailable in that session.